A nonprofit's volunteer developer wrote a reset script that sends null for every Claude setting on a Slack channel, and it fails on channels where someone once limited Claude to mentions. The culprit is Claude Tag's `reply_mode`: once stored, it can be changed but never cleared. Null sent to a channel that stores a reply mode is refused, while null sent to a channel storing none simply changes nothing. To restore Claude's default behavior, the script should send `automatic`, as in this body for the beta Claude API endpoint `POST /v1/organizations/claude_tag/slack_channels`:

```json
{
  "slack": {"channel_id": "C0456EFGH", "workspace_id": "T0123ABCD"},
  "settings": {"reply_mode": {"type": "automatic"}}
}
```

In that mode Claude reads along, joins in when it can help, and pauses on its own in quiet or busy channels.